A developer running a lengthy agent job usually wants Claude to use all the room it has, without reaching the end of the context while much of the work is still uncommitted. One sentence in Anthropic's sample long-task prompt expresses both wishes: "It's encouraged to spend your entire output context working on the task - just make sure you don't run out of context with significant uncommitted work." The surrounding lines suggest a clear plan and steady, systematic effort until the task is done. The practice is called encouraging complete usage of context.